**Q: Building an admin dashboard in Go. Does the Claude Tag API tell me what a channel overrides, or what's in effect?**

Either, and you choose per request. Each `GET` that returns channels or workspaces accepts the `include_inherited` query parameter, spelled `IncludeInherited` in Go and C# and `includeInherited` in Java and PHP.

Leave it at the default, `false`, to see overrides: `settings` contains what that channel or workspace stores itself, and anything it doesn't store is `null`. Set it to `true` to see the effective values after inheritance across the channel, its workspace and your Slack defaults. In that view `enabled` and `guest_policy` always have a value, while other settings can still be `null`. The Claude Tag API is a beta limited to Claude Enterprise organizations.